**Why recent turns can fail after older turns are summarized**

An app shortens a long Claude API conversation by replacing early turns with a summary and resending the latest turns word for word. On a model with preserved thinking, such as Claude Fable 5.2, the thinking blocks in those untouched turns stop validating. The API recomputes the conversation that preceded each block and requires it to match what the block's `signature` recorded, and those blocks were generated against the complete history. This pattern is called keep-tail compaction. A client cannot express it purely by appending to the transcript unless it uses the `compact-2026-09-04` beta.